**Honestly I don't want to deal with SSH keys or fingerprints at all. The plugin marketplace I'm adding to Claude Code is in a public repo. Is there a way around the SSH host key error?**

Yes. Add the marketplace by its `https://` URL, and SSH is out of the picture entirely. A marketplace is the catalog Claude Code installs plugins from, and errors such as `SSH host key is not in your known_hosts file` come from cloning it over SSH. With an `https://` URL, there is no SSH host key to accept:

```shell
claude plugin marketplace add <source>
```

Put the repository's `https://` URL in place of `<source>`. This workaround is for public repositories, like yours.